Advanced features, detailed examples and extra libraries can be kept out of an Agent Skill's main instructions and still be reachable. As the Skill grows, its author places such content in bundled files, and `SKILL.md` names each file by relative path and states when to read it. Claude then loads a file only when that condition arises. In Anthropic's PDF example, the advanced material lives in `pdf/reference.md`, which `pdf/SKILL.md` cites as `./reference.md`. Form-filling instructions, needed only for a task that involves completing a PDF form, live in `pdf/forms.md`, cited as `./forms.md`.